**Q: I'm new to this. The customer sent a picture of the drawing instead of a PDF. Which geometry path is that in the claude-for-manufacturing plugin's geometry estimate?**

That is path `C2`. In the geometry estimate contract, C2 means a drawing, and the drawing may arrive as a PDF, an image or a text extract. The model used for estimating is generated from the drawing's dimensions, tolerances and notes.

Two values of the `origin` field fit this path. A generated model is recorded as `built_from_drawing`. When an estimator types the feature list from the drawing by hand, the origin is `hand_entered`.